Dae-ho keeps his mail dashboard open on a laptop and on a wall screen in his workshop. In his home-made version, alerts reach only whichever browser connected last.

The TypeScript email-agent demo in the Claude Agent SDK demos repository (anthropics/claude-agent-sdk-demos) shows how to reach all of them. Its listeners are event-driven scripts that can raise a notification, and `EmailSyncService` keeps its WebSocket connections in an array named `clients`. The private method `broadcastNotification` loops over that array and sends the notification to each client as a JSON string:

```typescript
private clients: WebSocket[] = [];

private broadcastNotification(notification: any) {
  for (const client of this.clients) {
    client.send(JSON.stringify(notification));
  }
}
```

This method is what the callback given to `ListenersManager` invokes. When a listener calls `context.notify`, every connection in `this.clients` gets the same message, so both of Dae-ho's screens would show it.